Dana manages a small bakery and has noticed that every quick question to Claude begins the same way: she unlocks her iPhone, finds the app icon, waits, and types. She wonders whether the phone can reach Claude from places she already uses.

Claude for iOS has four features for this, all available on iOS 18 and above. The Claude widget puts chat, dictation and camera buttons on the Home Screen or Today View. The "Analyze Photo with Claude" control sends images to Claude from Control Center or the Lock Screen. The "Ask Claude" App Intent takes questions from Spotlight search, Siri, the Share menu and apps that support iOS intents. That same intent can also be used inside iOS Shortcuts to build workflows.

Dana's first check is her iOS version, since these features are available on iOS 18 and above.